`high_risk` and `indeterminate` are `reason_code` values that Claude Managed Agents attaches to `ask` and `deny` outcomes when the server evaluates a tool call under the `auto` permission policy. The code is nested in the tool-use event at `evaluation.evaluated_permission.reason_code`. It has two intended uses: your client branches on it, and your audit records keep it. It is not text to show to end users. Your client should also tolerate a `reason_code` that it doesn't recognize.